When one developer uploads a Skill to the Claude API, teammates in the same workspace do not need to upload their own copies. Access extends to every workspace member, not only to the person who uploaded it. This behavior is the Claude API's sharing scope for custom Agent Skills, the self-authored instruction packages that extend Claude, and it is described as workspace-wide.